An equity analyst who covers drug companies spends her mornings checking which trials are about to report, which programs a company has in development and which deals were signed. She wants an assistant that can help with these subjects and also point to documents she can cite in a note.

Maven Bio is a plugin listed in the Claude marketplace that addresses this subject area. Its listing describes its coverage as "Biopharma catalysts, pipelines, trials, deals, and the citable primary sources behind them." The description matches both halves of her need: the four topics she follows, and the original documents that support them. To use it, she opens the Maven Bio page in the Claude marketplace and selects "Add to Claude," which opens in a new tab.